At the top of a customs-form classification agent's prompt sits a mandatory deliberation routine that predates everyone on the team. They have cleaned up the rest of the opener and cannot tell whether this Claude API agent depends on the routine.

A two-cell ablation settles that cheaply. A cell is one configuration run through the eval:

1. The cleaned opener alone.
2. The cleaned opener plus the suspect block.

Compare cost and the held quality gate, the quality bar the app must keep meeting. When this test was run on a forced-reasoning ritual, the two cells landed within 2% on cost and tied exactly on the gate. The ritual was dead weight at the scale the test could detect.

One caution comes from that same test: the partial-credit diagnostic moved, so the tie applied to the gate only. The team should run both cells on its own eval.